**Can our engineering channel run Claude Tag on a different model and environment than the rest of the company?**

Yes. Both are per-scope settings in Claude Tag, where a scope is a channel, a workspace, or your whole organization. The **Model** setting picks which Claude model handles sessions in that scope. The **Environment** setting picks which cloud environment that scope's sessions run in. Open `claude.ai/admin-settings/claude-tag`, find the engineering channel's page on the **Channels** tab under **Claude's access**, and set each one there. Most controls on those pages need the Owner role or, on the Enterprise plan, the **Claude Tag Admin** permission, so you may need someone with one of those to make the change.